**Usually when I need a refresh token I append `offline_access` to whatever scope the user already granted. Our legacy Claude customers granted `org:billing_attribution`. Same trick?**

Not here. In Linked billing, a beta feature of Claude Platform OAuth, `org:billing_attribution` is deprecated and can't be requested with `offline_access`. A pushed authorization request that combines them gets `invalid_scope`.

The approval that gives a customer their own tokens drops the deprecated scope and asks for exactly this:

```
billing:attribution offline_access
```

Set up the app before sending that request. Turn on `billing:attribution` under **Billing** and turn on **Offline access** on the **Permissions** tab in the Claude Console, and make sure that the app has a default workspace. The customer then approves again with their existing user profile, with no unlinking first.